**Worked example: Priya prepares for her first API request**

Priya is taking the Claude Academy course "Building with the Claude API" and is about to make her first request to the Anthropic API. The request needs a secret API key, so she has to create one in the Claude Console before going further.

She has never used the Console, so her first step is to create an account and sign in. Her second step is to open the Billing page, where she finds no credit and adds some.

For the third step she starts creating a key. The Console first asks where her code runs, and she selects Somewhere else, as the course directs. That question isn't always shown, but the course gives this answer for when it is. In the dialog that follows, she types 'Anthropic Course' into the Name field. When she looks at her keys later, that name will tell her which one belongs to the course.

The Expires field asks her to choose a period for the key. The course advises a period long enough to finish it and offers 30 days as an example. Priya plans to be done in about three weeks, so 30 days leaves her room.

Her fourth step is to copy the key when the Console displays it. After signing in, checking credit, creating the key and copying it, she has what the request requires.